An organization that wants to know, in contractual terms, which services fall under its Business Associate Agreement (BAA) with Anthropic needs the list of Eligible Services. This includes a Claude Enterprise organization that has applied the HIPAA configuration to Claude Code (local mode) and Cowork (local mode). The list is on the Anthropic Trust Center, in a document titled Implementation Guide for HIPAA Entities.